**Will `save_to` refuse if the file already exists?**

*I'm writing a Rust CLI that stores files Claude produced. I've been assuming the Anthropic SDK returns an error rather than clobbering something on disk. Safe assumption?*

No. Saving a download overwrites whatever is at the path you give it. The Files API call for storing a file that Claude created is:

```rust
client.files().download(file_id).await?.save_to(path).await?;
```

`file_id` identifies the file, and `path` is the destination on disk. Both `download` and `save_to` take `.await?`. Because an existing file at `path` gets replaced, your program should pick that path itself, for example a location in an output directory that your CLI manages. Don't use the file's own name as the destination.